The owner of a small catering company asks Claude to draft a quote for a corporate lunch series and wants to know where to look in the reply. In Anthropic's Small Business plugin, the proposal-builder skill's output template sets a fixed order for the owner's review message:

```
## Proposal — <customer>, <job in four words>

**<total>** · <one line on how it was priced>

Based on: <the comparables used, with dates and amounts>

### Open assumptions

- <assumption> — <what happens if it's wrong, in dollars>

### Worth knowing before you send

- <risk, in plain terms>

<DOCX and PDF attached.>

<Send question.>
```

The caterer reads the heading and the bold total first. Next come the comparables, meaning the past jobs used for pricing, with dates and amounts. Assumptions and risks follow, then the attached DOCX and PDF, and finally the question about sending. The order serves the two things an owner checks before sending: price and scope.